**Our request diffs are clean within a single process. What could still break preserved thinking once a worker restarts?**

Persistence and resume hide edits in two ways, and both matter on Claude API models with preserved thinking, such as Claude Sonnet 5.5, where replayed `thinking` blocks must match the prompt, tools and messages that produced them.

First, look at how history is reloaded. If the conversation round-trips through a database or ORM and the replay rebuilds messages from those objects rather than from the stored wire JSON (the messages as sent), a lossy conversion becomes an edit.

Second, look at what gets rendered again. A restart, a resume, a deploy or a new template version may re-render the system prompt or the opening message, which changes content that the existing thinking blocks were bound to.